An engineering group at a furniture maker runs Claude through Microsoft Foundry. Its purchasing helper needs to open suppliers' online spec sheets, and a developer has been copying the text into prompts by hand.

Claude's web fetch tool, which retrieves the full content of webpages and PDFs from given URLs, removes that step. On Microsoft Foundry it is available for all models through the Messages API, whether the deployment is hosted on Azure or hosted on Anthropic. The Messages API is the only API listed for web fetch on Foundry, so the group should build the helper on Messages API requests and put the tool in `tools`:

```json
{"type": "web_fetch_20250910", "name": "web_fetch"}
```

This basic version works on both kinds of Foundry hosting. Azure-hosted deployments accept only `web_fetch_20250910`, while Anthropic-hosted deployments support every version.